Keeping a high-quality signal from an agent's evaluations takes ongoing upkeep. A change in the business process is the cue to refresh both the frozen data snapshot behind the evals and the test cases themselves. Separately, experts should confirm on a regular basis that the graders scoring the agent's results are still doing so correctly. This advice comes from Anthropic's December 14, 2026 article "Don't let infrastructure slow down your agent build."